**Q: Total beginner. The video course I'm following says to open the Anthropic console at `console.anthropic.com`. Is that course out of date?**

The address it gives is the older one, but you can still follow the step. On January 12, 2026, the Claude Console moved to `platform.claude.com` as part of Anthropic's Claude brand consolidation, and `console.anthropic.com` began redirecting there. The redirect is automatic, and Anthropic said that existing bookmarks and links would continue to work through it. When you open the link from your course and the browser ends up on `platform.claude.com`, you have reached the Claude Console as intended. For your own bookmark, save `platform.claude.com`, since that is the Console's home after the move.